Months into running an archive job, data engineer Hiroshi sees a retrieval from the Claude API fail with a 404. His error handler treats every 404 as a broken URL and files a bug against his own routing code.

The job calls Download File in the beta Files API, `GET /v1/files/{file_id}/content`. That endpoint can return the error code `file_expired` with HTTP status 404. Among the endpoint's six specific codes it is the only one that uses 404; the other five, including `file_not_downloadable` and `organization_on_hold`, use 400.

Hiroshi should change the handler so that on a 404 it reads `error.details.error_code` from the response body. When the value is `file_expired`, the job can report an expired file instead of a routing bug. Because the general HTTP errors are also possible on any method, he should not assume the code from the status alone.